A procurement manager at a logistics firm is buying warehouse software and wants to know how much money the vendor could owe if things go badly wrong.

That question is answered by the limitation of liability clause. The /review-contract skill in Anthropic's legal plugin (knowledge-work-plugins repository) tells Claude to check the cap amount, which may be a fixed dollar amount, a multiple of fees, or uncapped. Claude also checks whether the cap is mutual or applies differently to each party, whether it runs per-claim, per-year or in aggregate, and which liabilities are carved out, meaning left uncapped. A second set of checks covers damages: whether consequential, indirect, special or punitive damages are excluded, whether that exclusion is mutual, and what is carved out of the consequential damages exclusion. The result is not legal advice and needs review by a qualified legal professional.